**Q: Looking at a containment plan from Claude for Manufacturing, every quantity has a record cited beside it, yet nobody is assigned to any action. Why?**

Both are by design in the `ncr-writeup` skill, which writes nonconformance reports in Anthropic's Claude for Manufacturing plugin. Every containment entry cites where its quantity came from, such as a row on the `inventory` tab, a shipment record or a row in `production_output`. A derived number carries its provenance, since someone will need to go stand in front of that quantity. As for the assignments, `owner` is a required field with a null value. Containment actions are assigned by a person who knows who is on shift, and the skill does not guess at names.